Race conditions from assigning a host at runtime can be avoided in Zoom Video SDK by fixing roles in the join tokens. When a bot needs to create and manage a session, it enters first with `role_type: 1` in its JWT, which makes it host. A human holding `role_type: 1` follows as co-host and keeps that status, including the ability to end the session, once the bot has left. Other users enter as participants with `role_type: 0`. The Zoom plugin for Claude calls this the "Bot as Host" pattern.